**Which Cowork setup an owner should follow**

Whether members see **Chat** and **Cowork** as two separate options determines how an owner manages Cowork on a Claude Team or Enterprise plan. If the two are still separate, access to Cowork, the place its tasks run, and the actions that require approval are all set through the legacy Cowork admin settings. If **Chat and Cowork unified** is on, those legacy instructions are the wrong guide, and the owner uses the unified Claude experience setup written for their plan.